An insurance quoting team deploys its Claude Enterprise MCP tunnel with Argo CD in one place and Docker Compose in another, and gave one install the name `quotes-tunnel`. The engineer replacing the connect token (the secret that the tunnel client reads at startup) sees commands written for Helm and wonders which ones apply to her.

Unless a step says otherwise, four rules settle it:

- **Helm:** commands use `values.yaml` and the name `mcp-tunnel`.
- **Another install name:** that name replaces `mcp-tunnel` in each step and command for that install, including in linked procedures. She therefore writes `quotes-tunnel` for that install.
- **Docker Compose:** commands run in the install's deployment directory.
- **Argo CD or `kubectl apply`, including Kustomize:** the Helm instructions apply wherever the tool has none of its own.

Her Argo CD install follows the Helm steps except where Argo CD has its own instructions.